Claude for Government sign-in for Claude Code (early access) depends on two managed settings keys that must come from a system file, a macOS configuration profile, or a machine-level Windows policy:

```json
"forceLoginMethod": "gateway",
"forceLoginGatewayUrl": "https://<claude-for-government-host>/gateway-api"
```

If they do not arrive from such a location, the first launch can fail before a sign-in screen is shown. The administrator should recheck where the settings were placed for that operating system and then relaunch Claude Code. The message for this failure is `Unable to connect to Anthropic services`.